A wine importer lets Claude check cellar stock through a tool server that the company hosts. To match the server's logs with Claude requests, the developer lines up timestamps by eye.

API tracing, which exports spans (records of individual operations) to an OpenTelemetry destination, offers a direct link. On December 15, 2026, it began covering the requests and notifications that the Claude API sends to your MCP (Model Context Protocol) servers, such as `initialize`, `tools/list`, and `tools/call`. Each one got its own MCP client span, both on the Messages API and in Managed Agents sessions.

The link is the `traceparent` value that the MCP server receives, because it references that MCP client span. Have the stock server record the incoming `traceparent` with each log line, or use it as the parent of the server's own spans. A given stock lookup can then be found from either side.